Mid-conversation tool changes are not documented for Claude Fable 5.2 or Claude Mythos 5.2 on Amazon Bedrock, and neither is fallback credit. Bedrock serves both models only on its `bedrock-runtime` endpoint, and Anthropic's docs leave them off the Bedrock listing for these two features. Code that calls either model through Bedrock should treat both features as something it cannot count on.